Three questions help find weak spots in multi-phase agent work on Claude Managed Agents (beta). Does any phase rely on a list that might turn out empty? What do the agents' prompts mean by a word such as "confirmed" or "passed"? Is each value that a phase returns used or checked by a later phase? These checks apply to the dynamic workflow, the plan of phases and agent prompts that the agent wrote for a run.